"If a scan done for the study shows something unrelated, will volunteers be told?" A patient advocate reviewing a draft trial plan asks this, and also wonders whether volunteers will hear about side effects and results.

These questions belong in section 8.3.7, Reporting Events to Participants, of the clinical protocol template included with the clinical-trial-protocol skill in Anthropic's anthropics/healthcare repository. That section asks the protocol to describe how participants will be informed about adverse events (AEs), serious adverse events (SAEs) and study-related results, on an individual or aggregate level. It also asks for plans for detecting and managing incidental findings associated with study procedures, which is where the scan question is answered. The authors include content there if it is applicable and otherwise note the section as not applicable, so the advocate should find either a described plan or that note under the heading.